To get plugins working in a project, a developer needs Claude Code installed and running there before installing or configuring any plugin. Starting it means navigating to the project and running `claude`. One way to do the global install beforehand uses npm, a method that the main `anthropics/claude-code` README labels deprecated:

```bash
npm install -g @anthropic-ai/claude-code
```

This sequence of installing, running `claude` and then adding plugins comes from the Installation steps of the plugins README in the same repository.